A developer making a shared scoreboard for trivia nights on Zoom has already set up a Y.js document for conflict-free syncing. She now needs somewhere to keep the values, a way to change them for everyone, and a way to learn what another player just altered.

The Zoom plugin for Claude, in Anthropic's knowledge-work-plugins repository, answers this in the Y.js CRDT pattern of its Zoom Apps Collaborate mode guide. Shared state lives in a map taken from the `Y.Doc`, here named `ydoc`:

```javascript
const sharedMap = ydoc.getMap('app-state');

sharedMap.set('counter', (sharedMap.get('counter') || 0) + 1);

sharedMap.observe((event) => {
  event.keysChanged.forEach((key) => {
    console.log(`${key} changed to:`, sharedMap.get(key));
  });
});
```

Calling `sharedMap.set()` with a key and value syncs the change to all peers automatically, so she writes no send step. The `observe()` callback reports which keys changed through `event.keysChanged`, and `sharedMap.get(key)` reads each new value.